**The `private_key` path for a Zoom API connector**

`/crc/api_connectors/{connectorId}/private_key` is the Zoom Conference Room Connector (CRC) API path for an API connector's private key, with `{connectorId}` identifying the connector. According to the Zoom plugin's `crc.md` reference, it supports two methods: GET retrieves the key and PATCH updates it. The GET operation ID contains an apostrophe.

```
GET   /crc/api_connectors/{connectorId}/private_key   GetanAPIConnector'sprivatekey
PATCH /crc/api_connectors/{connectorId}/private_key   UpdateAPIConnectorPrivateKey
```